**Timeline: the 90-day life sciences AI pilot roadmap**

Anthropic's Enterprise AI Transformation Guide for Life Sciences divides a first AI pilot into three thirty-day phases. The guide's claim is that ninety days suffices to lay a foundation, demonstrate value with real users and win the mandate to scale, with no compromise to the rigor of regulated science.

**Days 1–30, "Start and scaffold."** This month is groundwork: it produces no output, but it decides whether the following sixty days hold up.
- A steering committee meets to settle the executive sponsor, decision rights and meeting cadence.
- The organization selects one or two lower-risk, high-value pilots, for example literature review or scientific documentation, and defines the workflow that each belongs to.
- Teams agree before launch on the adoption, efficiency, quality and satisfaction measures to track weekly, and record a baseline.
- Access controls, review requirements and escalation paths are written down so that compliance and quality teams can sign off before any user logs in.

**Days 31–60, "Prove."** The pilot enters real work.
- It runs inside actual studies and submissions instead of sandboxes, and a human reviews every output.
- Adoption, efficiency and quality numbers are checked each week so that friction is caught while there is time to fix it.

**Days 61–90, "Scale."** Results are converted into an expansion mandate.
- A post-mortem examines workarounds, surprises and adoption patterns beyond the headline numbers.
- The steering committee sees the metrics against month-one baselines and is asked for budget and sponsorship.
- A center of excellence is formed from pilot champions and proven validation practices, so that the second wave starts faster.
- Cross-functional demand from showcases shapes the next use cases, and anything that did not earn its place is sunset.